**Status checks and usage reports call for different credentials**

The token that checks whether a customer is linked isn't the one for reading that customer's usage. In Linked billing, a beta feature of Claude Platform OAuth, that token belongs to the operator service account, whose federation rule by default grants `workspace:developer` and not `org:admin`. Extending it with `org:admin` is discouraged because the scope spans the entire Admin API. Call the Usage and Cost Analytics API with an Admin API credential instead, for example an Admin API key or an OAuth access token scoped to `org:admin`.